**How to become eligible to lead an MCP Working Group or Interest Group**

Leading a Working Group (WG) or Interest Group (IG) in the Model Context Protocol (MCP) project requires Member status on the MCP contributor ladder. That ladder comes from SEP-2148, created on 2026-01-15, and the steps below follow its design as accepted. A companion document, SEP-2149, "MCP Group Governance and Charter Template", defines how the groups themselves operate.

1. **Start as a Contributor.** Anyone who contributes to MCP holds this role immediately, with no waiting period. A Contributor can submit issues and pull requests and take part in discussions.
2. **Choose the kind of work that suits you.** Code, specification work, documentation and community building all lead to advancement.
3. **Participate in a group.** Taking part in a WG or IG is itself a recognized pathway to moving up the ladder, so group work counts before you lead anything.
4. **Sustain the work.** Member status, meant for established and active contributors, needs a minimum of 2-3 months of meaningful contributions.
5. **Reach Member.** The role brings GitHub organization membership, triage rights and eligibility for WG/IG leadership.

Treat the 2-3 months as the earliest possible point and not as a promised date. Advancement is discretionary and may take longer in practice. A shorter path is possible only when Core Maintainers explicitly approve an exception and document the rationale. The minimum periods exist to protect the project from rapid privilege escalation.